`LNK2020: unresolved token` and `C3767: candidate function not accessible` are two build errors listed for C++/CLI wrappers in the Zoom plugin's UI Integration Guide for Zoom Video SDK Windows. The guide attributes `LNK2020`, a linker error, to a missing native .lib, which should be added under Linker → Input → Additional Dependencies. It attributes `C3767`, a compiler error, to native types exposed in the public API, and the fix is to use `void*` or wrap the type in a managed class.